`builtinBrowserDataImportEnabled` is a boolean key in Claude Desktop on 3P (third-party deployments), available since 20.12914.0, that lets users import another browser's cookies so sites open signed in within the built-in browser. A user confirms the import on their computer, then picks the browser and the sites. Claude can afterwards use those sites signed in as that user, subject to the same site policy and safety check. Imports from Chrome-based browsers also copy the chosen sites' saved data, and Windows supports only Firefox cookies. Switching the key off later leaves imported cookies until they expire or the user clears the browser's data.